Video capture in a React app on the Zoom Video SDK can be changed in two ways. One flips the current state, as in `toggleVideo({ fps: 30 })`. The other names the desired state outright, as in `setVideo(true, { fps: 15 })`, and each of them takes an `fps` option. These two functions, along with the `isVideoOn` value, are returned by the `useVideoState()` hook in `@zoom/videosdk-react`.

```tsx
const { isVideoOn, toggleVideo, setVideo } = useVideoState();

<button onClick={() => setVideo(true, { fps: 15 })}>
  Enable Video
</button>
```